Finance has asked the developer of a quarry equipment maintenance assistant for a formula that predicts what a resent request costs after Claude refuses one. The assistant keeps manuals cached and retries on a second model using fallback credit, which is in beta on Claude Platform under `fallback-credit-2026-07-01`.

The formula has two parts. The credited part is the cached tokens: those that the refused request read from its cache are billed at the fallback model's cache read price, which differs by model. For the credit, the cache is valued at the 5-minute write price, so that is the write rate to use when estimating the saving. The second part is everything else in the retry, which is charged at the usual model prices. Fallback credit adds no fee, so the formula needs no third term.